Only two helpers are busy, so why is there no room for another? The developer of a genealogy research assistant asks this late in a long session, after the lead agent has started a separate helper for each of 25 ancestors and most of them have already reported back.

The answer is the thread limit in Claude Managed Agents (beta). In a multiagent session, every subagent that the coordinator spawns runs in its own thread, a context-isolated event stream with its own conversation history. A session holds at most 25 child threads, and idle ones count just like working ones. Finished ancestors still occupy their slots.

Archiving finished threads makes room for more. Threads are also persistent, so when a question concerns an ancestor already researched, the coordinator can send a follow-up to that earlier subagent, which retains its prior turns, instead of spawning a new one.